**Q: I'm a contractor adding evals to a client's Claude app. My plan was to bring in my favorite eval framework and restructure their code around it. Reasonable?**

Reverse the order. Building an eval for a Claude app doesn't call for imposing a framework. Start by reading how the client's codebase is already structured, then fit the eval into that structure.

An eval needs only input examples, a way to run the app on each one and a way to grade each output, and those can take whatever form suits the stack. The runner is usually a plain Python script, and it can just as well be a CLI or a pytest suite if that matches what the project has. The `claude-api` skill's `/claude-api build-eval` command takes the same approach: it adapts to the existing code and brings no framework of its own.